**Q: I run safety for a contractor, and most of my mornings go to watching footage. What changed day to day for people in my job once Presien added Claude?**

A: Anthropic's case study on Presien, which makes computer vision for heavy machinery in construction and mining, reports three changes. Safety managers went from hours of daily video review to starting each day with an AI-generated risk briefing, so they could act on issues immediately. Compliance monitoring moved from periodic manual checks to continuous, policy-aware analysis. Supervisor briefings came to be generated from real incidents observed hours earlier, replacing generic templates. One site safety manager said: "I used to spend the first two hours of every day watching videos and filling in reports. Now I walk the site instead."